Check 1 of the `modernize-preflight` command, part of the code-modernization plugin for Claude Code, is titled "Detect the stack". It tells Claude to fingerprint `legacy/$system`, the directory or symlink holding the system's code, using file extensions and manifests. The fingerprint covers languages, the build system, and deployment and config descriptors. Claude then reports what it found together with the rough file split.